A chief financial officer sees a chart in which every part of a rival's patent claim lines up with an older document. He asks the company's litigation counsel whether the case is effectively won and the budget can be cut.

The `/claim-chart` skill in the litigation-legal plugin of Anthropic's claude-for-legal repository addresses this assumption directly. Patent invalidity must be shown by clear and convincing evidence under *Microsoft Corp. v. i4i Ltd. P'ship*, 564 U.S. 91 (2011), and the skill warns that "Prima facie in a chart is not proof at trial." One of its patent-mode guardrails, titled "Invalidity burden on the chart," tells Claude to state the clear-and-convincing standard on the invalidity chart itself. Counsel can point the officer to that stated standard and explain that a fully mapped chart is a draft for attorney review, while the burden still has to be met with evidence at trial.